Analysts at a research institute each entered their own provider settings in the app. Their IT coordinator wants to cap what they download from the compute server without replacing those working setups.

A device management profile that contains only app-behavior keys does this in Claude Desktop 5.1231.0 or later. He puts `remoteFileDownloads`, the key for downloads from SSH hosts and WSL Code sessions, in the profile with the value `limited`, and leaves out inference provider, bootstrap, and other keys outside that group. The profile's value then takes precedence over one from the Enterprise Admin Console, a bootstrap server, or the in-app configuration window. The user's or the console's configuration stays in place.

He updates all devices first. The profile still changes how WSL sessions and shell commands in Code sessions work.